**Q: I believe the brand-voice-enforcement skill ships with before-and-after samples showing enforcement in practice. Is that so, and is there anything else?**

That is correct, and there is one more file. The skill, in Tribe AI's Brand Voice plugin, lists two reference files. `references/before-after-examples.md` shows before/after content examples per content type. `references/voice-constant-tone-flexes.md` explains the "voice constant, tone flexes" model, in which brand personality stays fixed while tone adapts to content type and audience. That second file also covers the structure of the "We Are / We Are Not" table and the tone-by-context matrix.